An assistant at a talent agency is asked on a Friday afternoon to prepare notes on three screenplays before a Monday meeting: what happens scene by scene, who the characters are, and which existing films each one resembles. Reading all three closely would take most of the weekend. ScriptSense, a product from Jumpcut powered by Claude, was built to cut the hours spent analyzing each screenplay. The workflow is to upload the script to ScriptSense, which produces comprehensive script coverage, the industry term for a written analysis of a screenplay, in seconds. That coverage includes scene summaries, character breakdowns and similar titles. Jumpcut's founders built it so that entertainment teams could deeply consider a more diverse array of projects.